In a TypeScript application, measuring a prompt in Claude tokens is a single awaited call on the Anthropic SDK client. The application hands over the messages and the ID of the model that will serve inference, for example `claude-opus-5-6`, then reads the number from `.input_tokens`:

```typescript
const result = await client.messages.countTokens({ model, messages });
const tokenCount = result.input_tokens;
```

That call, `client.messages.countTokens` in the Anthropic TypeScript SDK, uses the Claude API's `count_tokens` endpoint. Prefer it to `gpt-tokenizer` or `tiktoken`, whose estimates are wrong for Claude.